# User Cost Report in the Claude API: A Briefing

The User Cost Report is an endpoint of Anthropic's Claude API that reports spending broken down by user. The Claude API reference documents it on platform.claude.com, among the beta organization analytics endpoints, on a page titled "User Cost Report".

**The operation.** The reference names it "Get Per-User Cost". It is called with the HTTP method GET at this path:

```
GET /v1/organizations/analytics/user_cost_report
```

**What it returns.** A call gives back cost figures with three properties. They are attributed per user. They are expressed in USD, that is, US dollars. They cover a date range.

**Its status.** Anthropic's documentation labels the endpoint as legacy. The label is placed at the very start of the description, which reads in full: "[Legacy] Get per-user cost in USD across a date range." A developer looking at the endpoint therefore meets two markers: the documentation page sits under the beta part of the API reference, and the operation itself carries the [Legacy] tag.

**Where the documentation is.** The page address is https://platform.claude.com/docs/en/api/beta/organization/analytics/user_cost_report. That address and the request path are spelled differently. The documentation URL uses the singular `organization` and includes `beta`, while the API path uses the plural `organizations` and begins with `/v1`. Both end in `analytics/user_cost_report`.